**Incident write-up: a handler that expected one tool call per Claude response**

**What happened.** A travel helper built on the Claude Messages API, using the Python SDK and `claude-opus-5-6`, offered a `get_weather` client tool, a function executed by our own application. Its handler took the first `tool_use` block and ignored the rest. With parallel tool use, one response from Claude can call several tools at once, so a question about two cities could leave a call unanswered.

**Immediate fix.** Both requests now include a `tool_choice` that asks for at most one tool call in each turn, which matches what the handler can process:

```python
tool_use = next(block for block in response.content if block.type == "tool_use")
weather = "15 degrees Celsius, partly cloudy"  # real lookup goes here
messages += [
    {"role": "assistant", "content": response.content},
    {"role": "user", "content": [
        {"type": "tool_result", "tool_use_id": tool_use.id, "content": weather}
    ]},
]
followup = client.messages.create(
    model="claude-opus-5-6",
    max_tokens=1024,
    tools=tools,
    tool_choice={"type": "auto", "disable_parallel_tool_use": True},
    messages=messages,
)
```

The rest of the flow is unchanged. Claude's content is appended as the assistant turn, the `tool_result` follows in a user message, the follow-up request repeats the same `tools`, and Claude's reply to the traveler arrives in a `text` block.

**Related risk.** We plan to add `web_search`. It is a server tool, like `web_fetch`, `code_execution` and `tool_search`, so it runs on Anthropic's infrastructure and its results normally reach us with no execution work. The exception applies when Claude calls the server tool in the same group of parallel tool calls as one of our client tools, such as `get_weather`.

**Follow-up.** Evaluate the tool runner in Anthropic's SDK as a replacement for this hand-written exchange. It runs our tools and returns their results to Claude automatically.